`meeting:write` is a classic Zoom OAuth scope described as "View and manage your meetings". Its counterpart `meeting:write:admin` is described as "View and manage all user meetings". Both list the same 25 associated APIs, among them Create a meeting, Update a meeting, Delete a meeting, Update meeting status, Create a meeting's invite links and Create a meeting template from an existing meeting. The descriptions come from the classic scopes reference in the Zoom plugin for Claude, which is based on Zoom's developer docs.